After reading a draft set of trades, an advisor wants to see how the proposed mix would have performed beside the client's present one, and he wonders why that view didn't appear automatically. In the portfolio-rebalance-review skill of Claude for Financial Advisors, this performance comparison is Step 4b, and it runs only on request. The close of Step 6, the output step, offers it. Step 4b runs when the advisor accepts in the same session, and it is not offered a second time once declined. The skill's reason is that saving a draft plan under the client's name before the advisor has weighed it reads as the recommended path. The allocation Before / After comparison in the drift analysis is different. It is the arithmetic of Step 4, the rebalance prep, needs no saved book, and is written either way.